**MATCH and the keep-or-revert rule**

MATCH is the pair-diff result showing that an edit to earlier history is gone. The pair diff is `prefix_diff.py` run on the two Claude API requests where a conversation first lost its `thinking` blocks on a preserved-thinking model such as Claude Fable 5.2, and each edit appears there as an attribution line. A fix whose attribution line goes to MATCH is kept. One case differs: a fix that clears its line but moves the quality eval is recorded and reverted, unless it was made for safety.